`client.messages.batches.create` submits PDF requests to Claude's Message Batches API from Python. The `client` is `anthropic.Anthropic()`. Each entry pairs a `custom_id` with `params`, which holds `model`, `max_tokens` and `messages`. The user message in `messages` contains the PDF and the question. Here `pdf_data` is the base64-encoded file.

```python
client = anthropic.Anthropic()
message_batch = client.messages.batches.create(
    requests=[{
        "custom_id": "my-first-request",
        "params": {
            "model": "claude-opus-5-6",
            "max_tokens": 1024,
            "messages": [{"role": "user", "content": [
                {"type": "document", "source": {
                    "type": "base64",
                    "media_type": "application/pdf",
                    "data": pdf_data,
                }},
                {"type": "text", "text": "Extract 5 key insights from this document."},
            ]}],
        },
    }]
)
```